How much Claude Opus 5.6 (`claude-opus-5-6`) thinks is adjustable, even though thinking itself is always on. A request that sets no level runs at `medium`. For less thinking, a developer picks `low`, and the other available levels are `high`, `xhigh`, and `max`. The Messages API calls this setting the effort level, and it goes in the `effort` field of `output_config`, written in Python as `output_config={"effort": "low"}`.